A nonprofit's developer tries to refresh a spreadsheet of claude.ai project IDs after several projects were upgraded. She searches API responses for a pointer from each old ID to its replacement and finds none.

An upgrade archives the classic project and creates an upgraded project in the new projects experience with its own ID, and no field links the two IDs. She has to collect the new ID separately.

For a few projects, she can open the upgraded project in claude.ai and copy the part of the URL after `/project/` and before any question mark. For many, she can use the **Project ID** column of **Export CSV** on the spend by project or tag page (grouped by project), `project_id` from `GET /v1/organizations/analytics/projects` in the Claude Enterprise Analytics API, or `id` from List projects in the Compliance API. The new ID then works with the project tag endpoints (beta).